**OpusClip for Claude: stated features set beside tool names**

The Claude marketplace entry for the OpusClip plugin (claude.com/marketplace/plugins/opusclip) describes the product in two ways. It gives a prose summary, which says that OpusClip turns long videos into ready-to-post short clips inside Claude, and it gives a list of tool names. For the middle of the workflow, where a user reviews, edits and organizes clips, the two descriptions can be compared directly.

| Feature in the summary | Related tools |
|---|---|
| Reading clips | `opusclip_list_clips`, `opusclip_describe_clip` |
| Reading transcripts | `opusclip_get_transcript` |
| Refining edits | `opusclip_get_editing_script`, `opusclip_apply_editing_script`, `opusclip_create_censor_job` |
| Organizing clips into collections | `opusclip_create_collection`, `opusclip_list_collections`, `opusclip_list_clips_in_collection`, `opusclip_add_clip_to_collection`, `opusclip_export_collection` |

The summary names three ways to refine an edit: reframe, auto-captions, and censoring of sensitive moments. Censoring is the only one of the three whose word also appears in a tool name, `opusclip_create_censor_job`. No tool carries "reframe" or "caption" in its name, although both are stated features of the plugin.

Collections, the groups into which users sort their clips, show the opposite pattern. The summary mentions them in a single phrase about organizing clips, while the tool list devotes five names to them. One of those names, `opusclip_export_collection`, points to exporting, an action that the prose summary does not mention.